**Q: My understanding is that the model-update skill in Anthropic's anthropics/financial-services repo refreshes the income statement and leaves the balance sheet alone. Do I have that right?**

That is mistaken. Step 2 of the model-update skill, "Plug New Data", includes a group of balance sheet and cash flow updates alongside the table of reported earnings figures. It tells Claude to update four items:

- cash and debt balances
- share count, including buybacks and dilution
- capex (capital expenditure), comparing actual with estimate
- working capital changes

These updates come before the workflow moves on to revising forward estimates in Step 3 and recalculating valuation in Step 4.